**The phrase "flag where I'm thin"**

"Flag where I'm thin," added to a gift pyramid prompt in the Claude app, tells Claude to do a comparison for the user. A gift pyramid lists the donations a fundraising campaign needs at each tier. With this phrase, Claude compares each tier's prospect requirement against a typical pipeline and calls out the prospect gap, instead of only stating the gift counts and requirements.